**Pretty sure `mount_path` is mandatory on file resources, so our wrapper library raises an error when it's blank. Correct?**

That check is stricter than the API. In Claude Managed Agents (beta), `mount_path` is optional and only decides where the file lands in the session's sandbox. When you supply it, the path is placed under `/mnt/session/uploads/`. When you leave it out, the file goes to `/mnt/session/uploads/<file_id>`. In Python:

```python
resources = [
    {"type": "file", "file_id": "file_abc123", "mount_path": "/data.csv"},
    {"type": "file", "file_id": "file_def456"},
]
```

The first entry appears at `/mnt/session/uploads/data.csv`, while the second takes the default location named after a file ID. Make sure that the uploaded file has a descriptive name so the agent can identify it. On Amazon Bedrock, sessions get files without the Files API.